**I put `prefix_mismatch_behavior` directly under `thinking`. Is that the right spot, and do I need anything else enabled?**

It sits one level deeper. The full path in a Claude API request is `thinking.block_binding.prefix_mismatch_behavior`:

```json
{
  "thinking": {
    "type": "adaptive",
    "block_binding": {"prefix_mismatch_behavior": "error"}
  }
}
```

The setting is in beta, so the request also needs the beta header `thinking-binding-controls-2026-08-01`. Its job is to decide what happens when a thinking block fails the prefix check, the test on models with preserved thinking (Claude Mythos 5.2, for example) that `system`, `tools`, and earlier messages haven't changed since Claude produced the block.

Include it only when thinking is on. A request that carries the setting while thinking is `"disabled"` or `"between_tools"` gets a 400 error, whichever model it goes to.